**Q: My Admin API key gets refused when I try to create a federation rule in the Claude API. Isn't this an admin endpoint?**

It manages organization settings, but Admin API keys are not accepted there. The beta Create Federation Rule endpoint, `POST /v1/organizations/federation_rules`, requires an OAuth access token that carries the `org:admin` scope. You can get such a token in two ways: run the command below, or obtain it through a workload identity federation rule.

```bash
ant auth login --scope org:admin
```

Send the OAuth token as a bearer token in the `Authorization` header. A successful call creates a federation rule owned by your organization, which is an authorization rule that binds an external OIDC identity to Anthropic.